Tomás writes data pipelines by day and likes to divide long functions with comment lines that label each part. He is adding a method to the Anthropic SDK for Python and wants its layout to match the project's.

The CLAUDE.md guide of the anthropic-sdk-python repository uses blank lines for this job. The statements that do one step stay together, and a single blank line separates the steps: the guard clauses, the setup, the call, the handling of its result. A `return` stays with the statements that compute its value. A short body that does one thing stays packed, and a comment is not used as a separator where a blank line will do. The guide's example has a guard, one blank line, and then the computation with its `return`:

```python
def retry_delay(self, attempt: int, *, response: httpx2.Response | None = None) -> float:
    if response is not None and (retry_after := parse_retry_after(response)) is not None:
        return min(retry_after, MAX_RETRY_DELAY)

    delay = min(INITIAL_RETRY_DELAY * 2**attempt, MAX_RETRY_DELAY)
    jitter = 1 - 0.25 * random()
    return delay * jitter
```